How a Helm deployment was set up decides where its MCP tunnel credentials live on Claude Platform (research preview). An operator without programmatic access made two Secrets personally, `mcp-tunnel-token` and `mcp-tunnel-cert`. Where programmatic access was used, a single Secret carrying the release name came from the setup component. One teardown command names all three and handles either case:

```bash
kubectl -n mcp-tunnel delete secret \
  mcp-tunnel mcp-tunnel-token mcp-tunnel-cert \
  --ignore-not-found
```